**Q: Surely I should master prompt-writing techniques first and worry about testing afterward?**

The reverse order serves you better. Understanding prompt evaluation first, meaning automated testing that gives objective metrics on a Claude prompt's effectiveness, gives you the foundation to measure improvements as you apply prompt engineering techniques. Suppose you restructure a prompt with XML tags or try multishot prompting. Without a measurement, you would be guessing about whether the change helped. Once you can reliably measure how effective a prompt is, you can experiment with different approaches and know definitively which ones work better.